A partner company has asked technical writer Helen for a link to a reference for the inventory API by Friday. What she has is an OpenAPI spec from the engineers, thin in places, and no published pages at all.

Each step she faces is a listed use of api-documentation, which is included in the Postman plugin for Claude. It is for defining or improving an API contract, which fits the thin parts of her spec. It is for generating documentation, and the input can be either a Postman collection or an OpenAPI spec, so her file qualifies. It is also for publishing API docs and for sharing a documentation link, the thing the partner actually requested. Helen can work from her agent across all four: contract, generation, publishing and the link.